Autocomplete comes up empty for the developer of a stamp collecting catalog. The app sends scans of stamps to Claude through `client.beta().messages()`, and since the types involved start with `Beta`, the developer typed `addUserMessageOfBeta` expecting a matching method to appear.

The Claude Java SDK names this one differently. On the beta `MessageCreateParams` builder (package `com.anthropic.models.beta.messages`), the call for a message made of content blocks is `.addUserMessageOfContentBlockParams(...)`, not `addUserMessageOfBetaContentBlockParams`. The method name has no "Beta" in it, yet the items in the list are `BetaContentBlockParam` values.

```java
.addUserMessageOfContentBlockParams(List.of(
    BetaContentBlockParam.ofImage(
        BetaImageBlockParam.builder() /* ... */ .build())))
```

The non-beta builder has a method with the same name that takes `ContentBlockParam` items. Because both packages define a `MessageCreateParams`, the import has to match the client path being called.